**Old Windows path workarounds in team instructions**

Kofi's game studio develops on Windows. Long ago he wrote the paths in the team's Claude Code skills with doubled backslashes, because the commands worked that way. Before rolling out an update, he wants to know whether that habit is still safe.

It needs a review. On Windows, Claude Code 2.1.340 (December 8, 2026) changed how Bash commands treat backslashes, to match Git Bash. Kofi should check skills and instructions for commands with two backslashes in a row.

Hooks deserve a look too. Version 2.1.341 (December 9, 2026) changed Bash on Windows to refuse most commands whose backslashes a `PreToolUse` hook doubled. Such a hook should be removed: it hasn't been needed since 2.1.340, and it can make `rm` delete the wrong files.